**When Setup recommendations won't display**

An open app that predates the **Setup recommendations** Claude sent can't display them. In Claude Code Projects, the public beta on Pro, Max, Ultra, Team, and Enterprise plans, you have three ways forward: ask Claude for a fresh setup proposal, refresh the page, or restart the desktop app. The error text that marks this case is "Couldn't show the setup proposal".